A product manager is about to put away a long conversation in which several choices were settled and a few lasting rules were agreed. He fears that some of them were only said aloud and never written down.

The Abo Fles plugin in the Claude marketplace has a close check for this moment. Its `/close` command runs before an archive. It writes Now and memory, then runs the evidence inventory:

```
memo.py close-check
```

After that, the close agent judges the `Close:` rules and the chat's decisions. That agent is `abofles-close`. It takes the session's close-check inventory and judges each `Close:` rule, along with every decision or standing rule said in chat, against the plugin's work memo. Running `/close` before archiving means the manager's spoken decisions are compared with what the memo holds.